# Questions before trying the OpenShell self-hosted sandbox demo

The anthropics/claude-quickstarts repository includes a demo that runs Claude Managed Agents sessions inside NVIDIA OpenShell sandboxes on your own machine. These answers cover what to have ready.

**Will it run on Linux?**
According to the demo's README, OpenShell needs Linux 6.2 or later, and the Landlock kernel feature has to be enabled.

**What about a Mac?**
The README lists Apple silicon Macs, running OpenShell through Docker Desktop. Two settings matter there: host networking must be on, and Enhanced Container Isolation must be off.

**Which other software is required?**
Besides OpenShell itself, the demo needs three tools at minimum versions.

| Tool | Minimum version |
|---|---|
| Docker | 28 |
| `jq` | 1.6 |
| `ant` CLI | 2.0 |

The `ant` CLI installs with `brew install anthropics/tap/ant`.

**How does the CLI authenticate?**
Either run `ant auth login` one time, or have `ANTHROPIC_API_KEY` exported in your shell.

**Does every step have to be done by hand?**
No. After installing OpenShell 0.1.2, the release the demo was tested with, change into `managed-agents/self-hosted-sandboxes/openshell` and start Claude Code:

```sh
claude "help me set up and run this self-hosted sandbox demo"
```

**What does Claude Code follow?**
It reads the demo's `setup-skill.md`. That file lays out ten steps, from checking the host to writing a policy for your own agent, and shows the expected output for each one. It also includes a table pointing to where OpenShell documents every policy field.